**Time-based commitments in SEP-1730**

Time-based commitments are the deadlines attached to SDK tiers in SEP-1730, the Model Context Protocol (MCP) SDK tiering proposal created 2025-10-29. One example is the Tier 1 requirement to acknowledge and triage issues within two business days. The community raised concerns that such timelines were rigid, but the proposal retained them and gave three reasons: they set clear expectations for users, they give maintainers measurable goals, and they allow flexibility through tier progression.